A language-learning app generates fresh practice exercises every morning with a scheduled agent. The developer points the recurring job at a different agent built on another model, and the update is rejected with a 400 error even though the schedule was untouched.

One cause to check involves async tools. The job is a scheduled deployment in Claude Managed Agents (beta), a resource that starts agent sessions on a cron schedule, and it has `async_tools` set to `{"type": "enabled"}`. The Deployments API checks the agent's models at two moments: when async tools are turned on, and when the deployment's agent is changed while they are on. If a model doesn't support async tools, the request gets a 400 error.

The developer can choose an agent whose models support async tools. Alternatively, setting `async_tools` to `{"type": "disabled"}` on the deployment first turns them off before the agent is swapped.